Following a provisioning ticket written in early 2026, a developer at an event staffing agency tries to create a key for a tool that reads Claude Enterprise settings. The ticket names a permission that the key creation screen doesn't offer.

The ticket predates a change. Before June 30, 2026, the Compliance API's effective organization settings endpoint required a scope of its own, `read:compliance_org_settings`. That scope was retired. It can't be selected or granted when a key is created, and it no longer grants access, so a key carrying only that scope gets 403 Forbidden. The developer should create a Compliance Access Key with `read:compliance_org_data`.

Older keys haven't vanished from view. A call to `GET /v1/compliance/organizations/{org_uuid}/settings` returns an `api_keys` list, and keys holding only the retired scope still appear there for audit and cleanup.